**All the text of a streamed response at once, in Ruby**

If the goal is the finished wording of a streamed response rather than its individual deltas, the `text` content blocks have to be joined after the stream ends. The Anthropic Ruby SDK does this for a `MessageStream` opened with `client.messages.stream`: one method blocks until the stream is completely read and then gives back those blocks concatenated. That method is `accumulated_text`.

```ruby
# stream is a MessageStream
reply = stream.accumulated_text
```